Most days, a mobile developer runs her Claude Code cloud sessions in the same Anthropic-hosted environment. Today one task belongs on her company's self-hosted environment. Her habit has been to edit her settings file, start the session, and then remember to change the file back.

The `--environment` flag spares her the edit. Her everyday default lives in the `remote.defaultEnvironmentId` setting, which selects the cloud environment for cloud sessions created from the CLI:

```json
{
  "remote": {
    "defaultEnvironmentId": "env_0123abcd"
  }
}
```

When she passes `--environment` with a self-hosted environment ID, one that starts with `ccpool_`, the flag takes precedence over that setting. The override covers only the one cloud session that the command creates. For the next cloud session she starts without the flag, `remote.defaultEnvironmentId` applies as usual.